SAP HANA CLI, a plugin for Claude Code, includes a performance monitoring category and a system administration category among its eight groups of capabilities. Performance monitoring covers four things: expensive statements, memory usage, blocking sessions and deadlocks. System administration covers three: health checks, diagnostics and INI configuration. An example request from the plugin's listing, "Check system health and memory usage", touches both categories.